**No retrieval ahead of need in the MCP Skills extension**

The ahead-of-need rule of the Model Context Protocol (MCP) Skills extension says that hosts MUST NOT retrieve skill files before they are needed. It covers three moments explicitly: connecting to a server, listing skills, and approving a skill. Approval works without the files because it binds to the manifest, the list giving each file's URI, SHA-256 digest, and byte size. No file retrieval is required for that binding.